**Q: Claude filled in my context files and posted a nice summary in the chat. Good enough, right? I'm not even sure where the files went.**

Don't rely on the summary. The Claude Academy course AI Fluency for Scientists (beta) has you leave the chat, open the files and read them yourself.

If the folder is on your computer, open Finder on a Mac or File Explorer on Windows, go to the folder, and double-click each file. If it is in a cloud drive such as Google Drive, open the drive in your browser, go to the folder, and click each file.

Since you don't know the location, ask Claude:

```
Where exactly did you save my files? Give me the full location.
```